# Remote marketplace or local directory: delivering your organization's Claude Code mod

A mod is a plugin that runs code inside Claude Code. Your organization's mods load where users' mods don't, so Claude Code must be able to tell that a mod came from you. There are two routes.

## A remote marketplace, such as a GitHub repository

This route needs Claude Code v2.1.324 or later. Managed settings must do all three of the following:

- set the plugin to `true` in `enabledPlugins`
- declare the marketplace in `extraKnownMarketplaces`
- list the mod's id in `prependPlugins` or `appendPlugins`

If you use `prependPlugins`, add `sec-default@builtin` too, which keeps Claude Code's built-in guard. Pin the marketplace and the mod's entry to control when the code changes.

## A directory on each machine

Three conditions must all hold:

- managed `enabledPlugins` sets the plugin to `true`
- managed settings name the marketplace as a directory by absolute path (an `extraKnownMarketplaces` entry does so and also registers it for the user)
- the marketplace lists the plugin by relative path, so that it loads in place

Choose this route only if device management can copy the directory to the same path everywhere. Settings delivered from the claude.ai admin console carry the keys but can't place the directory. The directory and each parent directory should be writable by an administrator only, since write access is enough to rewrite the mod.

## Order

Claude Code fires events at set points, such as before a tool runs, and hands each to the mods in turn. A qualifying directory mod precedes users' mods by default. Listing an id in `prependPlugins` runs the mod before users' mods, and `appendPlugins` runs it after. The id is plugin name, `@`, marketplace name: `acme-guard@acme-tools`.